An IP specialist at a garden-equipment company has a list of patent numbers from the engineers, and a few begin with letters. She needs to know which ones can be compared with the product claim element by claim element, in what is called a claim chart. The `fto-triage` skill in Anthropic's ip-legal plugin (claude-for-legal repository) analyzes utility patents only. When a patent on the radar has a `D` (design), `RE` (reissue) or `PP` (plant) prefix, the skill tells Claude to flag it and route it out rather than claim-chart it.

Each prefix has its own handling. A plant patent is out of scope and goes to plant-patent counsel. A design patent goes to the `infringement-triage` design patent branch and design patent counsel. A reissue is treated as a utility patent with added §252 intervening-rights and recapture-rule flags.